**A complete `tool_use` block is not permission to run the tool**

A `tool_use` block in a Claude API response is a tool call, and it can be fully formed even though the response was refused. A refusal can come after the block, and `stop_reason` then reads `"refusal"` where `"tool_use"` would have been. A tool call from a refused response must not be run, so filter on the stop reason first. In Python, on the parsed JSON:

```python
blocks = [] if response["stop_reason"] == "refusal" else response["content"]
```